A Start tier workload on the Claude API that needs more than 1,000 requests per minute from one row exceeds the standard limit for Claude Opus 5, Opus 4.x (4.8, 4.7, 4.6, 4.5), Sonnet 5, Sonnet 4.6, and Haiku 4.5. Those rows reach 5,000 on Build and 10,000 on Scale. The rows for Claude Opus 5.6 and 5.5, Sonnet 5.6 and 5.5, and Haiku 5.5 go higher, with RPM limits of 4,000 on Start, 10,000 on Build, and 13,000 on Scale.